# Worked example: cutting off a long answer with the Python Agent SDK

A script asks Claude for a long essay, changes its mind, and wants a short answer to a different question from the same session. The Agent SDK handles this with `interrupt()`, which halts a response partway and leaves the session open. The method belongs to whichever object runs the session. In Python that object is the `ClaudeSDKClient`; in TypeScript it is the `Query` object.

```python
import asyncio

from claude_agent_sdk import ClaudeSDKClient, ResultMessage


async def main():
    async with ClaudeSDKClient() as client:
        await client.query("Write a 2,000-word essay on the history of the printing press.")
        await asyncio.sleep(3)
        await client.interrupt()
        async for message in client.receive_response():
            if isinstance(message, ResultMessage):
                print(f"Response 1 finished: {message.subtype}")

        await client.query("In one sentence, what is a prime number?")
        async for message in client.receive_response():
            if isinstance(message, ResultMessage):
                print(f"Response 2 finished: {message.subtype}")


asyncio.run(main())
```

Three seconds after the essay request, `await client.interrupt()` stops the response. The first `receive_response()` loop reads what remains of it and ends at its `ResultMessage`, the message that closes every response. Since the response was interrupted, the line printed is `Response 1 finished: error_during_execution`.

The second `client.query()` comes after that loop on purpose: the next message should go out once the interrupted response's result has arrived. Claude answers it in the same session, and the output closes with `Response 2 finished: success`.

Two loops appear because each `receive_response()` loop quits after the next `ResultMessage`, so every response gets a loop of its own. Nothing has to be passed between them, as the `ClaudeSDKClient` retains the conversation's context across messages.